**Q: Claude Code exits right away when my TypeScript Agent SDK program launches it. Where do I find out why?**

On a known startup failure, Claude Code writes a result message before it exits. That `SDKResultMessage` has the subtype `error_during_execution`, and its `startup_failure_reason` field says why Claude Code refused to start. The field requires Agent SDK v0.3.274 or later. It is optional and applies to known startup failures, so test for it rather than assuming that every `error_during_execution` result has it.

```typescript
if (
  message.type === "result" &&
  message.subtype === "error_during_execution" &&
  message.startup_failure_reason
) {
  console.error(message.startup_failure_reason);
}
```